**Q: Our tools return huge, messy outputs, and maybe a handful of lines in them matter. All of it gets dumped into Claude's context and our token usage is painful. Is there any way to have the junk filtered out before the model reads it?**

Yes, this is one of the main benefits of Programmatic Tool Calling (PTC) on the Claude API. PTC lets Claude write code that calls your tools inside the Code Execution environment. That code can strip out irrelevant material before it reaches the model's context window, which can dramatically reduce token consumption.

Grepping is a good illustration: given large and noisy files, Claude's code can search them for the key information and pass along only the matches, leaving the irrelevant remainder out of the context window.